Mid-conversation system messages and per-message effort are the two Claude API features described here, and both are built on system messages. The first appends a system message to a conversation in progress, on the models that accept one; its page is `https://platform.claude.com/docs/en/build-with-claude/mid-conversation-system-messages.md`. The second concerns effort, the parameter whose levels trade cost against quality, and its request pairs a system message with a beta header. That request shape is given at `https://platform.claude.com/docs/en/build-with-claude/effort-per-message.md`.